**Q: How does my app find out what an MCP server can do?**

It asks through the MCP client, the component that links your application server to Model Context Protocol (MCP) servers. The client sends the MCP server a `ListToolsRequest`, which amounts to the question "what tools do you provide?" The server answers with a `ListToolsResult` containing the complete list of available tools.

Say your server holds an MCP client connected to a GitHub MCP server. The client sends `ListToolsRequest`, the GitHub MCP server replies with `ListToolsResult`, and your server then has the list of tools. Both message types are defined in the MCP specification. In an application built on Claude, that list is sent to Claude along with the user's question.